Claude Code 2.1.172 added nested sub-agents to Anthropic's terminal-based agentic coding tool. A sub-agent is an agent that has been spawned by another agent, and from this version onward such an agent could in turn spawn sub-agents of its own. The nesting was not unlimited: the release allowed it to go up to 5 levels deep.